**Private chat, personal account, and a surprising pull request author**

A backend developer has connected his Claude account and messages `@Claude` one-to-one in Slack. He asks it to check something in a tool he linked personally, then to open a pull request. The first action shows his name, while the pull request doesn't.

This is how Claude Tag handles direct messages. One-to-one DMs with `@Claude` from a member who has connected a Claude account run on that member's own claude.ai account, using that member's personal connectors, and the work is attributed to the member. Channel work differs, because there Claude acts under its own service accounts.

Pull requests are the exception. The Claude GitHub App authors them from DMs as well as from channels. These rules cover members with a connected Claude account; DMs from members without one are handled separately.